Developers whose Claude API traffic runs through someone else's library, proxy or gateway might be unable to see or fix what that layer rewrites, even though each rewrite changes their history. On Claude models with preserved thinking, a changed system prompt, tool list or earlier message can invalidate the thinking that follows. For that reason, whoever maintains the layer should let the resulting failure stay visible to the caller: the 400 error of the prefix check.